`BetaOrganizationRole` is the type of the `role` field on a `BetaOrganizationInvite`, the object returned by the Claude API's beta Create Invite endpoint (`POST /v1/organizations/invites`). It has nine possible values: `admin`, `billing`, `claude_code_user`, `developer`, `managed`, `membership_admin`, `owner`, `primary_owner`, and `user`. That set is wider than the request's `role` parameter, which accepts only five of them: `billing`, `claude_code_user`, `developer`, `managed`, and `user`, depending on organization type.